**Shaping a member listing in the Claude API: paging and filtering options**

Paging and filtering are the two ways to shape a list of organization members from the Claude API. Paging is handled by `limit` for the page size, `after_id` for the page following a given object and `before_id` for the page preceding one. Filtering is handled by `email` for an address and `roles[]` for one or more roles. Together these make up the five query parameters of List Users (`GET /v1/organizations/users`), and a request can leave out any or all of them.